The help-center article says a bulk import option is available on every account. An engineer's email says it only works for some. Daniel, who answers tickets for an inventory tool, has a customer waiting to hear which is true.

For disagreements like this, the `/customer-research` skill in Anthropic's customer-support plugin gives Claude five steps:

1. Note the contradiction explicitly.
2. Identify which source is more authoritative or more recent.
3. Present both perspectives with context.
4. Recommend how to resolve the discrepancy.
5. If the answer is going to a customer, use the most conservative or cautious answer until the conflict is resolved.

Daniel would therefore see both claims laid out, with an indication of which has the stronger standing and a suggested way to settle it. Until it is settled, his reply should follow the more cautious reading.